**Q: I just added a skill from Claude's directory. I assume I need to switch it on somewhere first? And if I turn it off later, do I lose it?**

There's nothing to switch on. A skill you install from Claude's directory appears in Customize > Skills already enabled, because that's the default. Claude can then use the skill automatically when it's relevant to what you're doing.

Turning it off doesn't lose it either. You can toggle the skill off at any time, and it stays in the directory, so you can re-enable it whenever you want it back.